**Built-in Explore agent: model inheritance**

The built-in Explore agent in Claude Code switched models in version 2.1.198 (July 1, 2026): it began inheriting the main session's model, capped at opus, instead of running on haiku. In the same release, subagents and context compaction started inheriting the session's extended thinking configuration, which was described as improving output quality on delegated tasks.